**Q: I assumed Claude's Skills feature only caught on with developers. True?**

Not according to Anthropic. Skills let a person teach Claude a workflow once and have it applied consistently, and Anthropic reported broader interest in them when it announced "A complete guide to building skills for Claude" on January 29, 2026. It said that since launching Skills in October, it had seen strong interest from four groups. Developers who want Claude to follow specific workflows consistently were one of them. The others were power users automating repeatable tasks like document creation or research processes, teams looking to standardize how Claude operates across their organization, and MCP connector builders pairing their integrations with reliable workflows.